# Design Note: Where Agent Skills Can Be Deployed

Agent Skills are organized folders of instructions, scripts, and resources that extend Claude through the API. This note records the platform, model, and data-retention conditions that apply to a service built on them.

**Maturity and platforms.** The feature is stable, and it holds that status on four platforms: the Claude API, Claude Platform on AWS, Claude Models on Google Cloud (Anthropic managed), and Microsoft Foundry (hosted on Anthropic).

**Microsoft Foundry limits.** Two conditions apply there. Skills are available only on deployments hosted on Anthropic. In addition, Foundry does not support the endpoint for downloading a skill version, `GET /v1/skills/{skill_id}/versions/{version}/content`, so a Foundry design cannot include a step that calls it.

**Data retention.** Agent Skills are not eligible for zero data retention (ZDR). The standard retention policy governs Skill data.

**Models.** The supported model IDs, grouped by family, are:

- Fable: `claude-fable-5-2`, `claude-fable-5-1`, `claude-fable-5`
- Mythos: `claude-mythos-5-2`, `claude-mythos-5-1`, `claude-mythos-5`, `claude-mythos-preview`
- Opus: `claude-opus-5-6`, `claude-opus-5-5`, `claude-opus-5`, `claude-opus-4-8`, `claude-opus-4-7`, `claude-opus-4-6`, `claude-opus-4-5-20251101`
- Sonnet: `claude-sonnet-5-6`, `claude-sonnet-5-5`, `claude-sonnet-5`, `claude-sonnet-4-6`
- Haiku: `claude-haiku-5-5`, `claude-haiku-4-5-20251001`

Two of these IDs carry a date suffix, `claude-opus-4-5-20251101` and `claude-haiku-4-5-20251001`, and a configuration file should reproduce them in full.